# The three phases of Claude enablement

Training people to use Claude across an organization is three jobs in sequence: Activation, Enablement and Habit. Champions, the power users who build and teach for their departments, lead much of it.

**Activation** brings each user to a first successful task with a connector, which gives Claude access to a tool such as Slack. Each role gets a curated first session, built on a one-pager or a distributed skill describing "your first 3 tasks". A champion demonstrates one task twice, as a short prompt without connectors and as a delegated task with them. One-to-many training follows the Introduction to Claude Cowork curriculum.

**Enablement** builds repeatable competence. Every user should end up relying on at least one skill (instructions for a specific task) and have at least one plugin (a package of skills and connectors) installed. The centerpiece is a skills workshop that champions run once per department, where each attendee builds at least one skill for their real work. Weekly 30-minute office hours, a skill of the week and monthly cross-department champion demo days support it.

**Habit** makes adoption last. Each user gets one scheduled task, a saved prompt that Claude runs automatically, such as a daily pipeline digest or a weekly report. Claude also becomes part of existing rituals: its digest is the standard for the weekly pipeline review, and it assembles the first draft of the monthly board deck.

One caution applies in this phase. Scheduled tasks carry the same access as other tasks, so their output appears in real tools. Inspect the first run to confirm that the output was posted, covers the right changes and reads as expected, since a timely but wrong summary erodes the team's trust.